**Turning off a session-only plugin you didn't pass yourself (Claude Code)**

Sometimes a parent process launches Claude Code with `--plugin-dir` on your behalf, and you don't want that plugin. In other cases a `--plugin-dir` plugin takes the place of a same-named plugin you would rather use. Both situations have one remedy: give the session-only plugin's id a value of `false` under `enabledPlugins`. Any settings file will do. With a plugin called `hello-plugin` in its manifest, the entry reads:

```json
"enabledPlugins": {"hello-plugin@inline": false}
```